Lacking written criteria does not have to mean inventing them from nothing. A developer who owns one CSV export that came out right can show it to Claude, ask which qualities make it good, and rewrite the answer as a list of gradeable statements. Starting from an example this way often beats starting with none. The list becomes the rubric, the markdown document that Claude Managed Agents (beta) requires for an outcome, where a grader scores the agent's work toward a defined result.